**Version history in a narrow Claude Docs panel**

Version history in Claude Docs has a current keyboard limitation tied to the width of the artifact panel, the panel where a doc is displayed. When that panel is too narrow to show version history beside the text, version history opens over the text. In that position, pressing Tab from the doc's toolbar doesn't reach it yet.